**Which picture formats will Claude take?**

*Our users upload all sorts of things: screenshots, phone photos, the odd WebP saved from a browser. I heard I need to turn everything into JPEG before calling the Claude Messages API. True?*

No, JPEG is only one of four supported media types. Messages API requests support:

* `image/jpeg`
* `image/png`
* `image/gif`
* `image/webp`

A PNG screenshot or a WebP download is therefore already in a supported format. A media type is the string that names the image's format. When you send a picture with the `base64` source type, that string goes in the `media_type` field of the image block's `source` object, for example `"media_type": "image/png"` for a PNG. For an upload in a format outside this list, convert it to one of the four before sending it.